A recurring agent job that skipped one night in spring, or ran twice one night in fall, may have been scheduled between 1 and 3 AM local time. Scheduled deployments in Claude Managed Agents (beta) start sessions when the wall clock matches their cron expression. When clocks jump forward, a time like 2 AM never appears, so nothing triggers. When clocks fall back, a repeated time matches on both occurrences. Two fixes avoid these daylight saving effects: using UTC, or moving the schedule out of the 1–3 AM local window.